**Reviewers say some eval artifacts open right in the report while others have to be downloaded. What decides that in the claude-api skill's full viewer?**

Two things decide it: kind and size.

Kind comes first. The full viewer (`build-report.mjs`) previews `image`, `svg`, `html`, `pdf`, `json` and `text` attachments. Anything outside those, meaning `file` attachments such as docx or pptx, gets no preview and shows up as a download chip.

Size applies as well. Attachment paths under about 2 MB are inlined into `report.html`, and larger ones stay as download links. A small generated SVG is therefore embedded in the report, a slide deck is a chip to download, and a large scanned PDF remains a link even though `pdf` is a supported kind. The lite report renders no attachments of any kind or size.